**"The request was blocked": what to do next**

Tomás, a grant writer at a nonprofit, asks Claude in a Slack channel to read a foundation's guidelines page. The reply says the request was blocked, and his deadline is that afternoon.

Claude Tag (Claude in Slack) may word this problem in several ways: the website isn't allowed, the request was blocked, or it lacks internet access. Claude opens links from the channel's sandbox, the isolated workspace where it runs, which reaches only websites the organization's setup allows. Tomás should:

1. Send the link he tried to open to his admin, the person who manages the organization's Claude account at claude.ai.
2. Ask Claude to search for the page while he waits, since a search often brings back enough of the content to answer.
3. Retry once the admin has allowed the website.
4. Start a fresh thread if it's still blocked.